At quarter's end, Hye-jin, a finance analyst at a game studio, has to say how much each department spent on Claude over the past three months. The studio's developers go through a Claude apps gateway.

Claude Code 2.1.317 added a cost report to the gateway's admin API:

```
GET /v1/organizations/analytics/cost
```

It reads past spend over a date range in total, per developer, per day or per IdP group, meaning a group defined in the identity provider that developers sign in with. If the studio's departments are IdP groups, the per-group view answers Hye-jin's question.

That grouping rests on another 2.1.317 addition: a daily record of each developer's IdP groups. Gateways with `admin:` set make the record and keep it for `admin.identity_retention_days`, and the cost report groups by it.